**Scope reference: `offline_access`**

Adding `offline_access` to an authorization request in Claude Platform OAuth (beta) asks for a refresh token, the credential that an app later trades for new tokens. On a billing connection, the scope must be sent only together with `billing:attribution`, so the `scope` value reads:

```
billing:attribution offline_access
```

The token endpoint includes `refresh_token` in its response only if the customer approved `offline_access`.